**Decision guide: choices to make when Claude works on a financial spreadsheet**

**Which model should handle the file?**
Look at how the tabs depend on each other. For a simple spreadsheet, Sonnet does well. For an inherited model with cross-sheet dependencies, where altering one assumption flows through four tabs, choose Opus 5.5. Each response takes longer, but Opus 5.5's deeper reasoning pays that back with fewer formula errors, better pattern recognition, and polished output files whose formulas, formatting and annotations remain intact.

**Should Extended Thinking be on?**
It is not a requirement. Consider switching it on when the job has several steps, since it lets Claude develop sophisticated layouts and logic across them.

**Will other people read the model?**
If stakeholders need the story quickly, ask Claude to add sparklines (small trend charts) or embed charts next to the key metrics, so nobody has to scan rows of numbers. The Claude Academy example of an inherited SaaS revenue model matched each type to a metric: customer counts got line sparklines, revenue got column sparklines, and margins got lines with high/low markers. A separate column showed growth from a baseline quarter.

**Has a forecast quarter already closed?**
Then ask Claude to swap the projections for actual results and split the variance, meaning the gap between forecast and outcome, by driver. A sample request gives Q4 2025 revenue of $8.2M against an $8.5M forecast and asks how much of the miss came from customer count, how much from ARPU (average revenue per user) and how much from churn, so the shortfall can be explained to leadership.